Producing an analysis and the slide deck that presents it involves two applications, a spreadsheet and a presentation tool. Both can happen in one session when Claude works across Excel and PowerPoint and takes its context along from one to the other. Anthropic offers this ability in Claude Cowork, the surface in the Claude desktop app meant for knowledge work that ends in a finished deliverable.